**`ttft_ms` on Claude Code's API request event**

`ttft_ms` is an attribute of the OpenTelemetry event `claude_code.api_request`, available on Claude Code v2.1.268 or later. It counts the milliseconds from the start of the request until the first event of the API's response stream arrives. The name stands for time to first token, but the measurement ends earlier than the name suggests, because that first stream event comes before the first token.